A travel app wants to move its destination write-ups from live Claude calls to cheaper overnight processing. The developer copies the request bodies from the chat screen, which display text as it arrives, and wonders what else must change.

Most of it can stay. The Message Batches API, which processes Messages requests asynchronously, accepts nearly everything the Messages API does, and that includes most beta features. A short list is excluded: `stream`, `speed`, `fallbacks`, `server_timeout_minutes`, and a `max_tokens: 0` setting. Async tools are also unavailable in batches.

For the travel app, `stream` comes out of every copied request, along with any other parameter on that list. Each request should set `max_tokens` above zero and avoid depending on async tools.